Events of different kinds come through one Claude API stream, and C# code has to sort them before using their contents. The SDK combines the test and the extraction in one call: a method checks the kind, works as an `if` condition and fills an `out` variable with the picked event.

```csharp
if (streamEvent.TryPickContentBlockDelta(out var delta))
{
    // use delta
}
```

These are the TryPick methods. The variable `streamEvent` has the type that every item of a `client.Messages.CreateStreaming` stream has, `RawMessageStreamEvent`.